To prove to customers that its weekly soil-report agent was launched, a farm-advisory service keeps a hand-made log built from the sessions it can find. Weeks in which nothing started are simply blank, with no reason recorded.

Claude Managed Agents (beta header `managed-agents-2026-04-01`) already keeps the fuller history. A deployment bundles an agent, an environment and a schedule, and every attempt to trigger it writes a deployment run record with the ID prefix `drun_`, whether or not the attempt succeeded. Failures can therefore be audited independently of the session lifecycle.

A successful run holds the `session_id` it created, and that session can be followed through the event stream or webhooks. A failed run holds an `error` whose `type` says why session creation was rejected. In Python:

```python
for run in client.beta.deployment_runs.list(deployment_id=deployment.id):
    print(run.created_at, run.session_id or run.error.type)
```